Elena, a consultant, installed a Claude Code plugin on her laptop and used it all week. Then she started a cloud session to work on the same code, and the plugin's commands were gone.

That is expected: plugins installed on a computer at user or local scope aren't available in Claude Code cloud sessions. A cloud session gets a plugin when she adds it to her claude.ai account. She goes to claude.ai/customize/plugins, where she can pick a listed plugin, add a marketplace, or upload a plugin. She then starts a new session to use it.

On Team and Enterprise plans, an Owner controls which of those three options members can use. If Elena's firm is on one of these plans and an option such as uploading is unavailable to her, an Owner is the person to ask.